Looking through your Claude Code config for the secret of an OAuth app won't turn it up, because that value is kept elsewhere. For a Model Context Protocol (MCP) server added with pre-configured credentials, Claude Code uses secure storage: either the system keychain (macOS) or a credentials file. The value handled this way is the client secret, entered through `--client-secret` when the server is added.